The Dropbox plugin for Claude handles Dropbox shared links in three ways: it can inspect them, create them, or reuse them. Its marketplace listing attaches a condition to this feature, saying these actions happen after confirmation. A user might ask, in the listing's own example wording, "Create a shared link for the Launch folder."